**Q: I just installed Anthropic's Small Business plugin and saw a skill called growth-pulse. What does it do?**

It answers one question for the owner of a small or medium business: is the growth engine actually working? The skill ships in the Small Business plugin, published in the GitHub repository anthropics/knowledge-work-plugins. It directs Claude to pull five kinds of information from whatever tools are connected: the sales trend by channel, funnel conversion, campaign return, the best and worst performing products, and customer sentiment. The result, called a pulse, is a single page that finishes with the three growth actions worth taking this week.